The waiting period of an Enterprise Frontier Safeguards (EFS, beta) application has tasks of its own. In Anthropic's Verification Portal, the application's page shows when to expect a decision and lists anything that you must answer or try again. Companies that intend to accept the EFS terms should use the time to prepare for the program requirements, which can be slow to meet. The decision comes by email, though on Claude Platform on AWS and Claude Models on Google Cloud (Anthropic managed) it might not reach you, so check the portal as well.